A postdoc designing small proteins to grip a receptor has planned several rounds of narrowing down candidates. She intends to leave the quality checks until the final shortlist, to save time along the way.

The Binder Gauntlet guide, in Anthropic's anthropics/life-sciences GitHub repository, asks for a different order. It ships the `binder-gauntlet` skill and tells Claude to run the skill's cheap checks at every selection round of a binder design session, not only at the end. The reasoning on the guide's back-tests page is cost: certain recurring flaws force a redesign when caught late and cost nothing when caught at round one. She can install the skill in Claude Code with:

```
/plugin marketplace add anthropics/life-sciences
/plugin install binder-gauntlet@life-sciences
```